The `quote-build` skill in Anthropic's Claude for Manufacturing plugin decides operation by operation how to treat actuals from an earlier drawing revision. Actuals carry the revision the job ran to, where that is recorded. If the revision history names a change to something an operation cuts or holds, those actuals are only a cross-check for that operation and not its basis. Operations that the change did not touch keep the actuals at rung 2, the closed-job actuals rung of the hours ladder, labelled with the revision they ran at.